In the Claude marketplace, the Verified developer tier marks plugins from developers whose identity has been verified by Anthropic. One plugin that holds this tier is filed under the Faith category and also under Reference docs. That plugin is Masjidbox, a tool for finding a masjid (mosque), and the developer credited with making it is also named Masjidbox.